Glob and Grep are built-in Claude Code tools that a subagent can receive even when the main conversation doesn't have them. This holds on macOS, Linux, and WSL. It departs from the usual pattern, in which a subagent (a specialized assistant working in its own context window) inherits the built-in and MCP tools available in the main conversation and has that set narrowed by filters.